A delivery dispatcher spoke a question into the Claude app on his phone and was puzzled when no voice answered; a written reply appeared on screen instead. He had used dictation, one of two separate speech features in Claude for iOS and Android. Dictation only changes how the prompt gets written. It turns speech into text, that text is sent as a written prompt, and Claude replies in text. Voice mode is the other feature, and it is a full spoken conversation: the user talks, Claude talks back, and Claude can use the user's connected tools. If he wants to hear the answer while his eyes stay on the route board, voice mode is the one to use. When he wants a written response he can scroll through and reread, dictation is the right choice.